Grace supervises second-line support for an accounting app. On hard cases she likes to bring a specialist and a trainee into the view of the customer's browser, and she has also seen customers hit reload in the middle of a call. She wants to know how many staff can join and what a reload does.

The Zoom Cobrowse SDK, which her team uses, allows up to 5 agents to join a single customer session. The original agent, the specialist and the trainee make three, which is within that limit.

If the customer refreshes the page, the session attempts to reconnect automatically within a 2-minute window. The SDK's get-started guide in the Zoom plugin describes this as an attempt. If an agent can't connect, its advice is to verify that the PIN is correct and the session is still active.